**The three pairs under "Commit message format"**

"Commit message format" is a sample Agent Skill on Claude Platform that teaches Claude through three input/output pairs, each matching a change description to a commit message. The first two outputs begin `feat(auth): implement JWT-based authentication` and `fix(reports): correct date formatting in timezone conversion`. The third has a bulleted body:

```
chore: update dependencies and refactor error handling

- Upgrade lodash to 4.17.21
- Standardize error response format across endpoints
```

After the pairs comes the explicit rule: "Follow this style: type(scope): brief description, then detailed explanation."